"Build a production-ready agent with Claude Managed Agents" is a session listed for Code with Claude on claude.com. Its listing describes it as a hands-on build session for Claude Managed Agents. According to that description, attendees deploy a production-ready agent from scratch. Once the agent is deployed, they debug it and monitor it live in the developer console.